Finding inventory for a given SKU, seeing which orders remain unfulfilled, looking into a hold or following a shipment are all checks that a ShipHero user can hand to Claude. The same is true of checking purchase orders and returns. Claude performs these lookups in the user's ShipHero account through a Claude marketplace plugin named ShipHero MCP.